**"Absent is not zero, and stale is not current"**

"Absent is not zero, and stale is not current" is a guidance file in Anthropic's Claude for Manufacturing plugin, stored at `shared/absent-is-not-zero.md` within `plugins/claude-for-manufacturing` in the anthropics/claude-plugins-official GitHub repository. It is shared across the plugin rather than tied to one skill. The file deals with what it calls "the single most common way a manufacturing skill produces a confident wrong answer." The plugin itself is a reference implementation that is not actively maintained or monitored.